**Q: Connector usage and skill usage are separate endpoints in Claude's organization Analytics API, correct?**

Correct. The Claude platform's beta organization Analytics API gives each its own path:

```
GET /v1/organizations/analytics/connectors
GET /v1/organizations/analytics/skills
```

Get Connector Usage, at the `connectors` path, returns per-connector usage. Get Skill Usage, at the `skills` path, returns per-skill usage. The two share the same time scope and paging style: both report on a given day, and both use cursor-based pagination. To see connector usage and skill usage for the same day, you call each of the two endpoints.